Two kinds of Code session in Claude Desktop on third-party (3P) need separate handling when an administrator decides how the Claude Code and Claude Desktop policies combine. In one, the Claude API is the provider and the session gets server-managed settings. In the other, a Claude apps gateway sends the session `code` settings. For both, the usual placement in a machine's Claude Code managed settings should not be assumed, because the location differs for the key involved, `parentSettingsBehavior`.